**Q: Back from a week off. Can Claude Tag catch me up on #sales-requests without me posting "what did I miss?" in there?**

Yes, as long as the channel is public. Open a direct message (DM) with Claude, name the channel, and ask what you want to know. From a Claude Tag DM, Claude can search any public channel in the workspace when you name it, so you get caught up without posting in that channel. Naming the channel matters, because that is how Claude knows where to search. A channel's connected systems, such as a CRM or tracker, stay with that channel and aren't available from your DM.